A Python developer wants a question sent to `claude-sonnet-5-6`, delivered as a series of events, and retried on another model by the Claude API if it is refused. The retry comes from server-side fallback, a beta feature requested through `client.beta.messages.create` with `fallbacks="default"` plus the beta name `server-side-fallback-2026-07-01` in `betas`. The usual `model`, `max_tokens` and `messages` stay in place, and `stream=True` makes the result iterable.

```python
import anthropic

client = anthropic.Anthropic()

stream = client.beta.messages.create(
    model="claude-sonnet-5-6",
    max_tokens=1024,
    messages=[{"role": "user", "content": "What causes a use-after-free bug?"}],
    fallbacks="default",
    betas=["server-side-fallback-2026-07-01"],
    stream=True,
)

for event in stream:
    print(event.type)
```